**Questions and Answers on Four Components of the ActiveCampaign Plugin for Claude**

*Which component writes or reworks an email campaign?*
`campaign-strategist` does. In the ActiveCampaign plugin for Claude it is responsible for planning, generating, editing and troubleshooting email campaigns. A user might turn to it to draft a new campaign, rewrite an existing one, copy a past send, plan email content or choose audiences.

*Where are tags, lists and segments handled?*
They fall under `contact-operations`, which manages contacts, lists, tags, segments and custom fields. Its intended situations are organizing contacts, performing bulk operations, cleaning up data and understanding segmentation strategy.

*Custom fields and custom objects sound similar. Does one component cover both?*
The plugin's marketplace listing places them in different descriptions. Custom fields are named under `contact-operations`, while custom objects are named under `deals-crm`.

*What else does `deals-crm` manage?*
It manages ActiveCampaign's sales CRM (customer relationship management) as a whole: deals, pipelines, stages, deal notes and owner assignment, in addition to custom objects. Creating or updating deals and building or reorganizing a pipeline are among its uses.

*Once a campaign has gone out, what analyzes it?*
`reporting-analyst` takes over for analysis. Campaign performance is one of its four subjects, the others being automation results, email metrics and engagement trends. It is intended for requests for reports, questions about how campaigns performed and questions about marketing analytics.